A scheduled job prunes stale containers from the registry at a robotics lab, keeping only the newest tag of each. The lab's experiment-logging agent has long-lived sessions open, and a server update is coming up on its cluster.

For a Kubernetes upgrade of self-hosted Claude Managed Agents, the operator builds the images from the new release's archive, tags them with that archive's release number (0.20.0 for the current release), and pushes them to the registry.

The pruning job is the hazard. Some existing sessions keep using the old sandbox image after the upgrade, so that image must stay in the registry next to the new one. The lab exempts it from the cleanup rule before pushing. The other old images are worth sparing too, since a rollback needs the previous archive, images and settings.